A graduate student in materials science has a folder of papers for a literature review and wonders whether they can all go to the model together. His roommate, a backend developer, has a similar question about a large repository. Neither has a feel for what a token count means in pages or lines.

Anthropic gave two yardsticks in its August 12, 2025 announcement of the 1M token context window for Claude Sonnet 4. It said the window lets developers process entire codebases with over 75,000 lines of code in a single request, or dozens of research papers in a single request. The student's folder matches the second example and the roommate's repository matches the first. Both figures are Anthropic's own illustrations of how much 1 million tokens, the model's maximum context, can hold.